# Questions and Answers: What Claude on iOS Changes and What It Keeps

The Claude iOS app can act in a device's apps from within a conversation. These answers cover what it alters, what it leaves to you, and what is retained afterward.

**Does Claude send my texts and emails?**
You do the sending. Claude drafts the message and shows a preview, and tapping the message card opens Messages or Mail with the content pre-filled. You review it, make any edits and send it as usual.

**What can it change in Reminders?**
Once Reminders access is granted, Claude can create reminders and add items to lists you already have. It can set due dates, priorities and notes, and it can manage recurring reminders for regular tasks. "Remind me to call the dentist tomorrow at 2 PM" is a typical request. The lists themselves are off limits: Claude cannot create or edit them.

**Is there a record after Claude acts in an app?**
Yes. These actions happen through tools, and the tool use is preserved in the conversation history in the same way as any tool's. That applies when Claude adds a reminder, creates a calendar event or shows places on a map.

**Will Claude remember my health information?**
Not by default. Health information is left out of memory unless you turn on the setting named **Include sensitive topics in memory**. With it on, Claude may remember health-related context from your conversations.

**Can it alter my Apple Health records?**
No. The health features read data only and cannot write or modify entries. They are in beta, for US users on Pro, Max and Ultra plans.